While drafting an internal wiki for a crossword-generation app, an engineer writes, "The agent's commands run on our own machine, so no conversation history is kept anywhere else." A teammate asks him to double-check that line.

The line is wrong for Claude Managed Agents self-hosted sandboxes (beta). Self-hosting the sandbox changes where tool calls execute, and it leaves data retention as it was. The feature is not eligible for zero data retention (ZDR); the one exception is self-hosted Managed Agents under Legacy ZDR. Managed Agents sessions are stateful resources, and their transcripts persist until you delete them. Tool inputs and outputs also travel to Anthropic's side, where the model runs.

An accurate wiki entry would say that clue-building scripts execute on the team's host, and that each session's transcript remains until the team deletes it.